**A teammate says the star in `acme/*` means literally every repo our GitHub org owns. Is that how Claude Tag Bundles read it?**

Your teammate is close, but the boundary is the GitHub App. In a Claude Tag Bundle's write access list (`repositories`), an `owner/*` entry covers every repository that the GitHub App reaches in the GitHub organization `owner`, and the App reaches the repositories that its installation covers. A repository outside the installation isn't included by the wildcard.

The coverage also grows over time. If the App comes to reach more repositories in `acme` later, `acme/*` covers those as well, and they get write access through the same entry. The wildcard form works only in the write access list. This is part of the Claude Tag API beta for Claude Enterprise organizations.